**60 in common use, 1 in the worked example**

Two values appear for the same setting when the Building with the Claude API course on Claude Academy merges semantic and lexical search rankings. The value 60 is the one often used. The value 1 is the one that the course picks for its worked example, because it gives clearer results, such as 1/(1+1) for a chunk ranked first. Both numbers fill the constant `k` in the reciprocal rank fusion formula, where each ranking contributes `1 / (k + rank)` to a document's score.